API tracing and SDK tracing divide Managed Agents tools according to what executes them. A tool that the API runs falls under API tracing. A tool that the session tool runner runs falls under SDK tracing, the OpenTelemetry feature of the Anthropic SDK, and so does a tool that the environment worker runs in a self-hosted sandbox. Those two SDK cases apply to the Python, TypeScript, and Go SDKs.